**Are memory paths case-sensitive? I believe they are, but I'd like to confirm before I rely on the `path` attribute of `anthropic_beta_memory`.**

They are case-sensitive. In the Anthropic Terraform provider's `anthropic_beta_memory` data source, the read-only `path` attribute is the hierarchical path of the memory (a text document) within its memory store. An example is `/projects/foo/notes.md`.

Three other rules apply alongside case sensitivity. A path always starts with `/`, it is unique within a store, and it has a maximum of 1,024 bytes. A memory's path can change, but its ID (`mem_...`) stays the same when that happens.